`StreamIdleTimeout` governs the gap without data that the Anthropic C# SDK tolerates once a streaming response from the Claude API is under way. Left at its default, the limit is 5 minutes, and a started stream that stays empty that long fails. The option can be placed on the `AnthropicClient` itself or passed through `WithOptions`, which leaves the original client unchanged. Assigning `Timeout.InfiniteTimeSpan` removes the limit altogether:

```csharp
using System.Threading;
using Anthropic;

AnthropicClient client = new() { StreamIdleTimeout = Timeout.InfiniteTimeSpan };
```